**Caching a whole Claude tool list with one marker**

An agent that sends several tool definitions to the Claude Messages API can cache all of them without marking each tool. Prompt caching stores a prefix, so a breakpoint at the end of the tool list covers the definitions that precede it as well as the marked one. Add `cache_control` to the final tool only. Below is such a tool, written as a Python SDK dictionary that ends the `tools` list:

```python
tools=[
    # ...earlier tool definitions, unmarked
    {
        "name": "get_document",
        "description": "Retrieve a specific document by ID",
        "input_schema": {
            "type": "object",
            "properties": {
                "doc_id": {"type": "string", "description": "Document ID"}
            },
            "required": ["doc_id"],
        },
        "cache_control": {"type": "ephemeral"},
    },
],
```